A librarian at a public research library is asked by five patrons in one day for help with government records, and she wonders which of them one tool could serve. Twinkle Hub, an open data service in the Claude marketplace, names its typical uses in its listing: legal and regulatory research, policy analysis, tracking what an elected representative has said and proposed, procurement and property research, and fact-checking. The paralegal looking up a regulation fits the first use, and the graduate student comparing policies fits the second. The voter following a legislator's statements and proposals fits the third, the small contractor studying past tenders fits the fourth, and the blogger verifying a claim fits the last. Each patron's jurisdiction still has to be among the seven that Twinkle Hub covers.